**Briefing: skill and plugin security scanning on Claude Enterprise plans**

Anthropic's Claude changelog entry of August 6, 2026, titled "Scan skills and plugins for malicious content on Enterprise plans", announced a beta security feature for organizations on an Enterprise plan. With it, such an organization can have third-party skills and plugins checked automatically for malicious content.

*What triggers a scan.* There are two triggers. A scan happens when someone uploads a third-party skill or plugin, and it happens when someone edits one.

*When the check takes place.* Scanning occurs before the skill or plugin can run in the organization.

*Status at announcement.* The feature was in beta on August 6, 2026, and it was off by default. Being on an Enterprise plan therefore did not by itself mean that uploads and edits were being scanned.

*Where it applied.* Anthropic named three places: Claude, Claude Cowork, and Enterprise plugin marketplaces.

*Anthropic's caution.* The company describes scanning as a single layer among an organization's protections. In its words: "It's one layer of protection, so still install only from sources you trust." The advice about trusted sources holds even where scanning is in use.